**When the Python example skips summarizing**

Three situations make Anthropic's Python loop for the Claude API carry on without summarizing: the conversation is still within its size threshold, it has no more turns than the number to be kept (leaving nothing older), or the last question has just been answered. Size is measured as `response.usage.input_tokens + response.usage.output_tokens`, since the reply becomes input on the following call, and stored in `conversation_tokens`. The matching test in this keep-tail compaction example (beta header `compact-2026-09-04`) reads:

```python
if conversation_tokens > COMPACT_AT_TOKENS and KEEP_TURNS < turn < len(QUESTIONS):
```